# Review Checklist for Initiating-Coverage Charts

An analyst reviewing the output of Task 4 (Chart Generation) in the initiating-coverage skill, from the equity-research plugin in Anthropic's financial-services repository, can test it against what the skill asks for.

**1. Is the formatting consistent?** The skill applies one standard to all charts:

- [ ] Resolution is 300 DPI.
- [ ] The color scheme is professional.
- [ ] Labels, legends and titles are clear.
- [ ] A figure number appears, as in "Figure 5 - Company Timeline".
- [ ] A source citation sits at the bottom.

**2. Does the football field match the sample code?** This chart shows each valuation method's price range as a horizontal bar. The skill's matplotlib sample uses `ax.barh` with `left=low` so that every bar floats from its low value, uses `ax.axvline` for the current and target price lines, labels the x-axis "Price Per Share ($)", and sets the 300 DPI resolution when saving:

```python
ax.barh(i, high - low, left=low, height=0.6,
        color=color, alpha=0.7, label=method)
ax.axvline(x=target_price, color='black', linestyle='-', linewidth=2,
           label=f'Target: ${target_price}')
ax.set_xlabel('Price Per Share ($)', fontsize=12, fontweight='bold')
plt.savefig('chart_32_valuation_football_field.png',
            dpi=300, bbox_inches='tight', facecolor='white')
```

**3. Are the Financial Performance charts all present?** In addition to chart_03 (revenue by product) and chart_04 (revenue by geography), this required group needs five files:

- [ ] chart_02 Revenue Growth Trajectory
- [ ] chart_10 Gross Margin Evolution
- [ ] chart_11 EBITDA Margin Progression
- [ ] chart_12 Free Cash Flow Trend
- [ ] chart_14 Scenario Comparison (Bull/Base/Bear)

**4. Does the chart index exist?** Step 5 has Claude produce a text file documenting all charts. Comparing that index with the saved image files shows whether any chart is missing from either one.